**Anthropic SDK tracing for version 5 models and Mythos Preview**

The Anthropic SDK's stable OpenTelemetry tracing supports these model IDs from version 5 onward, plus one preview model:

| Family | Supported IDs |
|---|---|
| Opus | `claude-opus-5`, `claude-opus-5-5`, `claude-opus-5-6` |
| Sonnet | `claude-sonnet-5`, `claude-sonnet-5-5`, `claude-sonnet-5-6` |
| Haiku | `claude-haiku-5-5` |
| Fable | `claude-fable-5`, `claude-fable-5-1`, `claude-fable-5-2` |
| Mythos | `claude-mythos-5`, `claude-mythos-5-1`, `claude-mythos-5-2`, `claude-mythos-preview` |

The feature emits spans for the SDK's requests and for tool uses that the tool runner runs.